**Adjusting session resources to your repository in a Claude Code self-hosted environment**

Within a self-hosted Claude Code session, the heaviest and least steady demand usually comes from builds and tests. The container has to hold their peak and still have space for the Claude Code process itself. If a build peaks at about 4 GiB, the suggested 4 GiB starting memory leaves nothing for Claude Code and should go up, and the same reasoning applies to the CPU values. The way to find those peaks is to run and measure a representative build of the repository. This applies to runners in self-hosted environments, a public beta on Team and Enterprise plans.